Only self-hosted Managed Agents under Legacy ZDR are excepted from the rule that Claude Managed Agents is not eligible for zero data retention (ZDR). A session keeps state, and its transcript remains until you delete it. The same terms cover sessions whose agent calls an OAuth-protected MCP server under its own identity, which is the job of workload authorization grants (WAG), a beta that organizations obtain by request on the Claude API.